**Reversia: Profile of a Translation Company on the Claude Platform**

Reversia is a startup based in Paris that translates online stores into other languages. Its product is built on the Claude Platform and integrates natively with Shopify, so a merchant controls translation from the Shopify admin that the merchant already uses. The scope is the entire store: product descriptions, collections, blog posts, navigation, SEO (search engine optimization) metadata, and the structured data fields that power modern Shopify storefronts.

Anthropic's case study on Reversia reports that more than 100 brands use the platform. It supports 110+ languages, a count that includes regional variants, and adding a language carries no per-language surcharge.

Merchants pay a flat monthly subscription rather than a rate per word translated. By Reversia's own estimate, that subscription costs a typical store 70–80% less than traditional per-word translation pricing. The figure is a company estimate and applies to a typical store.

For quality, Reversia relies on human audits. Independent, native-speaking translation professionals review batches of merchant content across multiple language pairs, and Reversia reported that accuracy in those audits consistently landed at 99%. At the time of the case study, the primary model producing Reversia's translations was Claude Sonnet 4.6.